**I'm new to the Anthropic Java SDK. My web service calls `AnthropicOkHttpClient.fromEnv()` inside every request handler so each request gets a fresh client. Is that a good pattern?**

It isn't. An application should create no more than one client. Every client has a connection pool and thread pools, and those are more efficient when requests share them. Building a client per request gives up that sharing.

Create the `AnthropicClient` once and have all your handlers call the Claude API through that instance. If one handler needs different settings for a while, such as another base URL or retry count, call `withOptions()` on the shared client. That gives you a modified configuration that reuses the same connection and thread pools.